The customer-inquiry-intake skill, included in the Claude for Manufacturing plugin, reads a customer RFQ (request for quotation) in whatever shape it arrived. The plugin's listing gives several examples: a PDF drawing package, a 40-line spreadsheet, a portal export, a phone photo of a marked-up print, or a forwarded thread.